Omar, a market researcher, is about to build his first crawler with a colleague watching, and he wants to tell her in advance what will happen after he enters the command and in what order.

He is using the Zyte Web Data plugin for Claude Code. After he runs `/scrape` with a URL and a description of the data, the plugin walks him through five stages. First comes defining the extraction schema, the set of fields to collect. Second is analyzing the website structure. Third, a Scrapy project is created. The fourth stage generates page object code, which extracts the data from pages. The fifth assembles the spider, the program that crawls the site. Deploying the finished spider to Scrapy Cloud is outside these five and uses a separate command, `/scrape-deploy`.